A mathematical physicist worries that the proof checked near the end of an automated run might differ from the proof actually drafted. If a model rewrote a long argument while passing it along, the checker could be reviewing a different text.

The `/math-proof:siege` skill in the math-proof Claude Code plugin specifies how that handoff is made. Its SELECT BRIEF has the judge, the sub-agent directing the attempt, write exactly one verify query, `DIR/r3_verify.md`, where DIR is the run directory. The file must contain the complete current draft proof, and the brief says how it gets there: "copied in full from DIR/proof.md with the shell — cat —, not retyped". The worker that checks the draft thus receives the whole text of `DIR/proof.md` as the shell command `cat` reproduced it.